"Beyond Standard Prompting" is the appendix of Anthropic's Prompt Engineering Interactive Tutorial, a nine-chapter course on prompting Claude that is no longer maintained. The README describes the appendix as a set of even more advanced methods. Its three topics are Chaining Prompts, Tool Use, and Search & Retrieval, and it is listed after Chapter 9 in the table of contents.